**A file frame said `"web"` and a later prompt frame in the same conversation said `"desktop"`. Is the data inconsistent?**

Both can be correct, because `source.client` refers to different things depending on the frame. With Inference hooks, available only to Claude Enterprise organizations, a file frame (sent to your AI security server when **Check files** is on) describes the app that uploaded the file. Prompt frames and tool call frames normally describe the app that sent the user's latest message. Someone who uploads in a browser and then writes from a desktop app would produce the pair you saw.

You may also see no value at all. Scripts and scheduled runs can have `source.client` `null` or absent, so keep a default policy for that case.